An organization on a Team or Enterprise plan chooses how much conversation and tool content its Cowork OpenTelemetry events include. What users type is covered by the `userPrompts` category, what the model replies by `assistantResponses`, and tool call arguments by `toolDetails`. These are three of five categories in Cowork's content capture settings. Leaving out `assistantResponses` does not always exclude replies, since Claude Desktop 1.17377 and later include them by default when prompt text is carried.